**Our backup is three days old and we've deleted things and locked out an agent since. What needs redoing after we restore self-hosted Claude Managed Agents?**

Treat both kinds of change as undone. On a release with workload authorization grants (beta), repeat every deletion you made after the backup, and stop the agent's access a second time.

Stopping access means removing the MCP server's entries and toolsets from the agent and from each subagent that any of its versions lists, having the authorization server refuse them and revoke their tokens, restarting your servers, and revoking any other vault credential for that MCP server where it was issued. Leave the `wag` credential and its vault in place while you do so. Finish this work before putting back the hosts you removed for the rollback.